The post-write hook in the Chief of Staff Agent example from Anthropic's claude-cookbooks repository logs to an audit trail. In the expected flow, it comes into play after the subagent results have arrived: the Chief of Staff writes the report to disk, triggers the hook, and, once the logging step is shown, returns an executive summary to the user. The closing lines of the Mermaid sequence diagram, where `Hooks` is the Post-Write Hook, are:

```
Chief->>Chief: Write report to disk
Chief->>Hooks: Trigger post-write hook
Hooks->>Hooks: Log to audit trail
Chief-->>User: Executive summary
```